`model-check`, a Claude command in the anthropics/claude-cookbooks repository that validates Claude model usage in pull requests, opens its instructions with a limit on scope. The line is marked **IMPORTANT** and reads: "Only review the files explicitly listed in the prompt above. Do not search for or review additional files." Claude therefore checks model references in the changed files it was handed and in no others.